Devon, a backend developer at a ticketing company, already has an API key and is setting up Claude Code on a new laptop. He would like to start with that key and avoid the browser sign-in that normally appears the first time the tool runs.

Claude Code can skip its first-launch login prompt when an API key is supplied through the `ANTHROPIC_API_KEY` environment variable. Two things have to happen. Devon sets `ANTHROPIC_API_KEY` to his key, then runs `claude` in the terminal. Claude Code asks whether to use the key, and he approves it.

The approval is part of the condition: the skip applies when the variable is set and the user approves the key at that question. In the ordinary case, with no approved key and no earlier sign-in, Claude Code opens a browser window for login on first launch.